Three things go into each follow-up request after an application runs tools for Claude: the original messages, the assistant's response, and a user message that holds the `tool_result` blocks. Those blocks carry the outputs for the `tool_use` blocks in Claude's response, of which there can be one or more. The exchange starts from a request with the `tools` array and the user message, and it repeats for as long as `stop_reason == "tool_use"`. Written as a `while` loop on that condition, this is the canonical client tool loop of the Claude API.